The Motion plugin in the Claude marketplace comes with eight tools. Its listing names them as follows:

- `get_chat`
- `get_chat_export`
- `get_motion_features`
- `get_session_status`
- `job_status`
- `list_chat_exports`
- `list_chat_messages`
- `list_chats`

Four of the names begin with `get_`, three begin with `list_`, and `job_status` is the one that carries neither prefix. The plugin's stated scope is browsing existing Motion chats, messages, job status and saved exports.